**A colleague wants to add Metal to Claude, and I'm assuming it lets everyone see everything the firm keeps in Metal. Is that how it works?**

No, not according to Metal's listing in the Claude marketplace. The listing says that Metal does its work "while respecting each user's Metal permissions," so the permissions that a person has in Metal still apply when that person uses it from Claude.

Within those permissions, the listing describes five uses: finding relevant firm history, inspecting source documents, reviewing deal context, mapping contacts, and running approved workflows. The last one carries its own condition, because the description refers to approved workflows specifically. All of these statements are the listing's own description of Metal.